**Failed sends and phone uploads in Claude's file transfers**

File transfers with connectors (beta) can deliver a file even when the send appears unfinished. If a send to a connected app fails or you stop it, check the app before you try again, because the file may have arrived. When uploading from a phone, keep Claude open on your screen and don't let the screen turn off until the file has finished uploading.